Optibot Code Review, the AI code review plugin for Claude Code, includes authentication management and CI/CD integration. It offers two ways to authenticate. A user can log in interactively with OAuth, or can use API keys for headless environments such as GitHub Actions. The API key route lets a user add automated code review to a deployment pipeline.